**My experiments left a pile of Claude Agent SDK sessions in a scratch project folder. How do I wipe all of them, forks too?**

List the sessions for that project directory and delete them one by one. Forks show up in `list_sessions()` as rows of their own, so the same loop removes them. In Python, with `claude-agent-sdk` v0.1.51 or later:

```python
from claude_agent_sdk import delete_session, list_sessions

for s in list_sessions(directory=DIR):
    delete_session(s.session_id, directory=DIR)

remaining = list_sessions(directory=DIR)
print(f"{len(remaining)} session(s) remaining.")
```

Set `DIR` to the project directory you want emptied, and check it before running the loop. Each `delete_session()` call is a hard delete that removes the transcript file.